**My manager wants a dollar figure before we try Bito. Is there any reported return on investment, or time saved?**

Anthropic's case study on Bito gives both. Teams using Bito's Claude-powered tools reported a "$14 return per $1 spent on AI developer tooling." They also recovered "1 full work day per sprint," time that had previously been lost to tedious review processes. When you pass these along, note that the return is what teams reported, as relayed in the case study. Its headline states the same return as $14 ROI for every $1 spent on AI code review.